**Final checks of the egress rule switch**

The last step in switching Claude Code self-hosted runners to the egress rule for the self-hosted Agent Proxy (public beta) has three checks, in order. First, check the runner's tokens, unless the runner registers directly. Second, check the egress rule from a throwaway runner, a container or VM started from the runner image under the same rule, and include the outside firewall and inbound checks. Last, check that the rule selects the tag, account, or labels of a runner that your `spawn-runner` hook or fleet started.